**Q: In `managedMcpServers` I set `"*"` to `ask` and one specific tool to `allow`. As I remember, the wildcard wins and that tool still prompts every time. Correct?**

That was the old behavior. For third-party (3P) deployments, Claude Desktop v18.57950.1 (2026-12-08) changed `toolPolicy` in `managedMcpServers`. In Chat and Cowork, a tool set to `allow` by its exact name no longer asks at every call when a wildcard, such as `"*"`, is set to `ask`.

Code is different: there, Claude Code's usual approval still applies. Review the tools that you allowed by exact name, because in Chat and Cowork the `ask` wildcard no longer makes them prompt at every call.